**Which approval setting applied to a Cowork tool call**

Cowork's approval settings appear in exported OpenTelemetry data under values that differ from their labels. **Skip all approvals** is reported as `"bypassPermissions"`, **Manually approve** as `"default"`, and **Automatically approve**, which is how Cowork shows Auto mode, as `"auto"`. The value reflects the mode in effect at the moment the call's permission check started. Team and Enterprise organizations find it in the `permission_mode` attribute of the `tool_decision` event, sent by Claude Desktop starting with version 3.1623.0.